**Two columns, one tab, one run**

To make macOS provide `/mnt` for a self-hosted Claude Managed Agents worker that mounts memory stores (beta), you need a line with two columns: the name `mnt`, and the directory that holds `memory`. A tab must separate them. Repeating the step adds a duplicate, because the write appends every time, so do it once and only after checking the file's current contents. A missing file isn't a problem, as it gets created, and the added line is echoed back to you. The line goes into `/etc/synthetic.conf`:

```bash
printf 'mnt\tSystem/Volumes/Data/mnt\n' | sudo tee -a /etc/synthetic.conf
```